**Compaction and caching: two built-ins with different jobs**

Context compaction and prompt caching both act on the history of a Claude Managed Agents session. Compaction deals with size: as the session approaches the maximum context, the API automatically condenses the history so the interaction can continue. Caching deals with repetition: historical tokens that repeat are cached, which reduces processing time and cost. Both are built-in session features.